**One feature's ZDR status doesn't spread to the others**

An organization on Claude Platform can go on using its ZDR eligible features exactly as before after adopting a server-held conversation for a long agent loop. The server-held conversation is a message thread, created on `POST /v1/messages` with `"thread": {"type": "create"}` under the beta header `message-threads-2026-08-12`. Threads themselves fall outside ZDR eligibility, but using them does not affect the use of any other ZDR eligible feature.